Fast mode for Opus 4.8 was deprecated as of October 30, 2026, according to the Claude Code 2.1.316 changelog, which says it will be removed on November 30, 2026. Once it is removed, fast mode requests on Opus 4.8 return an error, and they do not fall back to standard Opus 4.8. The changelog advises migrating to Opus 5.5 to keep the speedup.